A developer who gives Claude a tool may need the arguments in each call to match the JSON Schema written for that tool. On Claude Platform, the feature that enforces this compliance on tool inputs is called strict tool use. It is a separate topic from the beta SDK tool runner, which executes tools and manages the agentic loop. When the requirement is schema-compliant inputs from Claude, strict tool use is the feature to look up.